**I saw "100% English" for every Claude model in the multilingual numbers. Did they all get a perfect score?**

They didn't; the 100% is a baseline. Anthropic's multilingual performance data for Claude comes from Global-MMLU, a benchmark that extends the MMLU (Massive Multitask Language Understanding) test set to 42 languages. The scores are zero-shot, so the model answers without example questions in the prompt.

Each figure is expressed as a percentage of the same model's English score. English is therefore 100% for every model by construction. When Claude Opus 5.6 shows 99.2% for French, it means its French score is 99.2% of its own English score. It does not mean that the model answered 99.2% of the French questions correctly.